An account that may issue outbound identity tokens, a role that may request them, and an issuer address to hand to Anthropic are what AWS has to provide before its workloads exchange STS tokens for Claude API access. These correspond to enabling outbound web identity federation at the account level, allowing `sts:GetWebIdentityToken` on the workload's IAM role, and copying the STS issuer URL. Together they form the AWS-side setup of Workload Identity Federation.